A Claude Code session inside a sandbox can leave something behind for later: hooks, permission rules, or MCP servers written to a configuration path, which then run unsandboxed the next time you start Claude Code. The opening exists because the write grants you give the sandbox runtime (`@anthropic-ai/sandbox-runtime`, a beta research preview) still cover other locations from which Claude Code loads configuration. Close it by listing those paths under `denyWrite`.